A Business Associate Agreement (BAA) between your company and Anthropic affects which offerings you can use on Amazon Bedrock. If that agreement is in place, your organization currently has no access to the beta of Enterprise Frontier Safeguards (EFS) on Bedrock. Finding out whether your company has a BAA with Anthropic therefore answers one eligibility question before any EFS setup work with AWS begins.